**Post-incident review: mail trust lost after upgrading self-hosted Claude Managed Agents on Docker Compose**

**What happened.** A team's SMTP server uses a certificate from the team's own certificate authority (CA). After an upgrade of the self-hosted Claude Managed Agents stack, the routine mail test no longer passed:

```bash
docker compose exec cma-server /opt/cma-server/bin/linux_amd64/cma-server check-mail \
  -config /etc/cma-server/config.yaml -to user@example.com
```

The host is x86; an Arm host would use `linux_arm64` where the path says `linux_amd64`.

**Cause.** The new stack was started without `ca.pem` and with an unedited `docker-compose.yml`. Each upgrade requires copying `ca.pem` and repeating the `docker-compose.yml` edits before the new stack starts.

**Repair.** The team redid the setup that applies when `.env` has no earlier `SSL_CERT_FILE` value:

1. They placed the certificate beside `docker-compose.yml` under the name `ca.pem` and ran `chmod go+r ca.pem`.
2. They uncommented the mount to `/etc/cma-server/ca.pem`. Their `cma-server` service has its own `volumes:` list, so the mount went there too.
3. They confirmed `SSL_CERT_FILE=/etc/cma-server/ca.pem` in `.env`.

A deployment whose `.env` already points `SSL_CERT_FILE` at a certificate file adds the CA certificate to that file instead.

**Restart.** The operator opened a terminal free of `ANTHROPIC_`, `CMA_`, `SSL_CERT_` and proxy variables, and reused the `COMPOSE_FILE` value that had started the stack (the same `-f` options work too):

```bash
docker compose up -d --force-recreate cma-server
docker compose ps cma-server
```

The status read `healthy`. Had it not, the next command would have been `docker compose logs migrate cma-server`. The mail test then reported that the SMTP server accepted the message.

**Follow-up.** The upgrade procedure now lists the `ca.pem` copy and the Compose edits ahead of the first start.